**What does a house-rules file for PR Steward actually look like? An example would help.**

PR Steward, the agent that pushes fixes to GitHub pull requests, takes repository-wide rules from `.claude/skills/steward/SKILL.md` once you merge the file to the default branch. The file can open with frontmatter and continue with plain bullet rules:

```markdown
---
name: steward
description: House rules for PR Steward in this repository
user-invocable: false
disable-model-invocation: true
---

- Work on failing checks, merge conflicts, and Important findings from Code Review.
- Leave comments from human reviewers to the author.
- Regenerate `package-lock.json` with `npm install`. Don't edit it directly.
- The `e2e-nightly` check is flaky. Re-run it once before you look for a cause.
```

The first two bullets say which work PR Steward takes on. The third covers one file, and the fourth covers one flaky check.